A retail analytics company calls Claude Sonnet 4.6 through Amazon Bedrock's `bedrock-runtime` endpoint. After a developer adds a beta header to show status lines during Claude's reasoning, requests return a 400 error.

The feature is thinking titles, requested on a streamed Messages API call with `thinking.display` set to `"titles"` and the header `thinking-display-titles-2026-12-01`. It is in beta on the Claude API, Amazon Bedrock, Claude Platform on AWS, Claude Models on Google Cloud (Anthropic managed and Google managed alike) and Microsoft Foundry.

One caveat covers this case. On `bedrock-runtime`, Claude 4.6 and earlier models might reject the header with a 400 error, and Claude Sonnet 4.6 is in that group. When the rejection happens, the developer leaves the header out and picks another display value. Both changes are needed, because `"titles"` without the header also returns a 400 error.